Thinking and response text share one hard cap on Claude Fable 5.2 and Claude Mythos 5.2, so requests at `high`, `xhigh` or `max` effort need that cap, `max_tokens`, set large. A developer who wants briefer answers or another tone from these models should edit the prompt, since the effort level has little influence on reply length. Picking the level itself takes measurement: values that worked for Claude Fable 5.1 are replaced by results from running each level against your own evals, a procedure called an effort sweep.